Server-side checks for Claude Code's auto mode arrive according to each platform's rollout, so they may not have reached your platform, region, or credential yet. This is the likely explanation when the "this session isn't eligible" notice keeps appearing and no gateway or proxy is in the path. To confirm it, contact support or your company's admin, or report it with `/feedback`.